A request from a PHP application to the Claude API can go wrong because no connection is made, or because the answer comes back with a 4xx or 5xx error status. The Anthropic PHP SDK reports both kinds of failure by throwing an exception. In either case the thrown object belongs to a subclass of `Anthropic\Core\Exceptions\APIException`.